# How to log tool costs from a Claude API response

Every cost log for a tool-using application can start from the `usage` object in the Claude API response. A request in which Claude ran one web search returns something like this:

```json
{
  "usage": {
    "input_tokens": 105,
    "output_tokens": 6039,
    "cache_read_input_tokens": 7123,
    "cache_creation_input_tokens": 7345,
    "server_tool_use": {
      "web_search_requests": 1
    }
  }
}
```

1. **Store the four token fields.** Keep `input_tokens`, `output_tokens`, `cache_read_input_tokens` and `cache_creation_input_tokens` in separate columns, along with the model name. Token prices, including the price of a cache read, differ by model.

2. **Store the counters under `server_tool_use`.** Web search activity appears as `web_search_requests`, and web fetch activity appears as `web_fetch_requests`.

3. **Add the search fee as its own line.** On the Claude API, 1,000 web searches cost $10 USD, and that amount comes on top of the standard token costs for the content that searches generate. One search is one use however many results come back. A search that fails with an error carries no charge.

4. **Record actual counts for computer use and browser use.** The overhead figures for `computer_toolset_20260801` (about 4,500 input tokens) and `browser_toolset_20260801` (about 6,600 input tokens) are approximations for the default members. The exact input token count for a given request is the one that `usage` reports, so log that value instead of a constant.

5. **Estimate before sending when you need a forecast.** The token counting endpoint estimates a request's input tokens in advance, and it works for requests that declare either toolset. Saving the estimate next to the reported figure lets you check how close your forecasts are.